`bash` and `web_fetch` are session tools in Claude Managed Agents (beta): the first executes bash commands in a shell session and the second fetches content from a URL. Tools like these give real capability to instructions injected through the `.claude/skills/` directory of a mounted GitHub repository, since the files there load as agent instructions with no review step. When a repository has external contributors, audit its `.claude/skills/` before mounting it.